**Q: Where would a reviewer see the assumptions behind the different cases in a datapack-builder pack?**

They go in an assumptions schedule. When projections are included, the datapack-builder skill, part of the investment-banking plugin in Anthropic's financial-services repository, has Claude build scenarios (the Management Case, the Base Case and the optional Downside Case) and requires them to be documented in that schedule. It shows the key assumptions by scenario, namely revenue growth, margins and capex %, along with the rationale for each adjustment. It also contains sensitivity analysis on key variables and a comparison to industry benchmarks. Historical forecast accuracy is included if it is available.